**Worked example: printing Claude's reasoning summary and answer as they stream**

A developer wants a console program that asks Claude Opus 5.6 (`claude-opus-5-6`) for a database migration plan and shows a summary of the reasoning as well as the plan. The program uses the Anthropic Python SDK and adaptive thinking, the mode in which Claude determines whether to think.

```python
client = anthropic.Anthropic()

with client.messages.stream(
    model="claude-opus-5-6",
    max_tokens=20000,
    thinking={"type": "adaptive", "display": "summarized"},
    messages=[
        {
            "role": "user",
            "content": "Plan a no-downtime move of a 2 TB orders table.",
        }
    ],
) as stream:
    for event in stream:
        if event.type == "content_block_delta":
            delta = event.delta
            match delta.type:
                case "thinking_delta":
                    print(delta.thinking, end="", flush=True)
                case "text_delta":
                    print(delta.text, end="", flush=True)
```

The `thinking` parameter does two jobs. Its `type` selects adaptive thinking, and its `display` value asks for a summary of the reasoning. Without `"summarized"`, many models leave the summary out. The default is `"omitted"` on Claude 4.7 and later models and Claude Mythos Preview.

The loop walks over events, keeps the `content_block_delta` ones and branches on the delta's type. Note that the field names differ: summary text is in `delta.thinking`, and answer text is in `delta.text`.

Running the program can go two ways. If Claude Opus 5.6 thinks, the thinking block streams ahead of the text block, so the summary prints above the plan. If it does not think, there is no thinking block and only the answer prints.

The console may also sit quiet at first. Claude Opus 5.6 and Claude Sonnet 5.6 deliver the summary once the reasoning has ended, and any `thinking_delta` events before then hold empty strings.